**`configs`, `cache_control` and `allowed_callers` on the browser toolset entry**

`configs`, `cache_control` and `allowed_callers` are the three fields that a `browser_toolset_20260801` entry accepts in addition to `type`. The entry sits in the `tools` array of a Messages API request and declares Claude's browser use tool. `configs` is an object whose keys are member names such as `navigate` or `read_console`. The value under each key accepts two fields, `enabled` and `defer_loading`.

```json
{
  "type": "browser_toolset_20260801",
  "configs": {
    "read_network": { "enabled": true, "defer_loading": false }
  }
}
```